# Permanently deleting a chat through the Claude API's compliance endpoint

Among its compliance endpoints, the Claude API has one called Delete chat. It is invoked as `DELETE /v1/compliance/apps/chats/{claude_chat_id}`, and it removes a chat for good, together with every message and every file associated with that chat. The operation is destructive. Once it succeeds, there is no way to reverse it.

The chat to remove is named by a single path parameter, `claude_chat_id`. Its value is a string holding the chat's tagged ID, which looks like `claude_chat_abc123`. A request for that chat would therefore go to `/v1/compliance/apps/chats/claude_chat_abc123`.

Deletion happens in a fixed order. The endpoint starts with the chat's remote sessions and deletes those first. When it cannot confirm that the remote sessions are gone, it answers with HTTP status 503 and the error code `chat_delete_remote_sessions_unconfirmed`, and the chat itself stays unchanged.

A successful call returns status 200 and a short JSON body. The field `claude_chat_id` is a string that reports the ID of the Claude chat that was deleted. The field `type` is optional; it is a constant string that confirms the deletion, and its default value is `claude_chat_deleted`.

Two outcomes are thus worth telling apart. A 200 means that the chat, its messages and its files have been permanently deleted. A 503 carrying `chat_delete_remote_sessions_unconfirmed` means that the chat was not altered by the request.